The `github_repository` resource in Claude Managed Agents (beta) mounts a repository in a session and takes five fields. `type` (always `"github_repository"`) and `url` are required, while `authorization_token`, `mount_path` and `checkout` are optional. Some SDKs spell them differently:

| Field | Java, PHP | C# | Go |
| --- | --- | --- | --- |
| `type` | `type` | `Type` | `Type` |
| `url` | `url` | `Url` | `URL` |
| `authorization_token` | `authorizationToken` | `AuthorizationToken` | `AuthorizationToken` |
| `mount_path` | `mountPath` | `MountPath` | `MountPath` |
| `checkout` | `checkout` | `Checkout` | `Checkout` |